An operations director fears that handing an AI tool to every team will produce scattered experiments that nobody can list. He asks whether any company has spread such a tool widely and still kept a record of what people do with it.

Jamf, which manages and secures Apple devices, is a reported case. Anthropic's Jamf case study says the company documented 285 Claude use cases across all 16 of its departments, and that 98 of them were fully implemented. The study describes this as happening without compliance exposure or ungoverned sprawl. It presents the result as following from how Jamf ran its Claude Enterprise rollout: a governance framework sorted use cases by risk and complexity. The director should keep the two numbers apart, since 285 were documented and 98 were fully implemented.